Once an organization telemetry destination exists, its ID is the handle for reading, changing or removing it. The path is /v1/organizations/telemetry_destinations/{destination_id} in every case. Reading is a GET and changing is a POST, each answered with a `BetaTelemetryDestination`, whereas removal is a DELETE answered with a `BetaDeletedTelemetryDestination`. Anthropic's TypeScript SDK names these beta calls `retrieve`, `update` and `delete` on `client.beta.organization.telemetryDestinations`.

```ts
const destinations = client.beta.organization.telemetryDestinations;

destinations.retrieve(destinationID, { ...params }) // GET
destinations.update(destinationID, { ...params })   // POST
destinations.delete(destinationID, { ...params })   // DELETE
```